`identity_changed` is a finding class of the `owner-liveness-sweep` action in anthropics/claude-plugins-community. It is raised when a recorded owner login now resolves to a different GitHub account id than the committed baseline records, the baseline being the file that maps owner logins to account ids. No other finding class of the sweep fails the run. Every marketplace entry under the affected owner needs review before any further bumps.